A secondary school teacher preparing a lesson on AI opens Claude Free and realizes she cannot explain to her class what the word "trained" means. Her draft slide says the model was "programmed with answers," which she suspects is wrong.

Anthropic's explanation gives her a better slide. Claude is a large language model, and large language models are trained on a variety of content, such as text, images and multimedia. The purpose of training is for the model to learn the patterns and connections between words and content. She can add that data obtained from public websites is one example of the material Anthropic uses to develop and train its AI models. Her revised slide describes pattern learning across several kinds of content, and it drops the idea of a list of pre-written replies.